**Q: What do I get back from `/review-contract`?**

A: In Anthropic's Legal Productivity Plugin (anthropics/knowledge-work-plugins), this command reviews a contract against your organization's negotiation playbook, the standard positions that you record in `legal.local.md`. You run it as:

```
/review-contract
```

The review does three things. It flags deviations, meaning places where the contract departs from your playbook. It generates redlines, which are proposed edits to the contract language. It also provides business impact analysis. The plugin's disclaimer applies to this output: it is not legal advice, and licensed attorneys should review AI-generated analysis before it is relied upon for legal decisions.